**My custom tool finished its job just after the Claude Managed Agents session hit its spend cap. Is the result stranded, or can I deliver it?**

Deliver it. A session at its budget cap still accepts settle events, which resolve work already in progress instead of starting new work. There are four: `user.tool_confirmation`, `user.tool_result`, `user.custom_tool_result` and `user.interrupt`. Your result goes in as `user.custom_tool_result`.

Those four are the only events accepted at the cap; something like `user.message` returns a 400 that names the list. Sending a settle event does not get the session past the cap. Only changing or removing the session budget resumes the paused work.